An organization that wants to confirm for itself that its Access Transparency events were not removed or changed after entering the transparency log does not have to write a verifier from scratch. Anthropic publishes one as open source. It works against the transparency log, a beta feature that the Compliance API serves as signed checkpoints and Merkle proofs. The verifier is named `axt-verify`, and the code is hosted on GitHub at https://github.com/anthropics/axt-verify.